**Claude Opus 5 vision strengths and old workarounds**

Claude Opus 5 is strong at understanding charts, documents, and diagrams. It is also strong at UI and frontend visual replication. Prompts tuned for prior models sometimes contain vision workarounds, that is, prompt instructions added to compensate for how those models handled visual input. Re-validate such workarounds on Claude Opus 5, because they might no longer be needed.